Three questions about Claude API capacity lead to three different places. Is prompt caching working well? The cache hit rate is on the Claude Console's Usage page (`platform.claude.com/spending/api-usage`). What limits apply right now? The Console lists them on its Rate limits page (`platform.claude.com/spending/rate-limits`). How can a program read limits or set a workspace's limits? That job belongs to the Rate Limits API.